**Q: `404` on `/team-chat/api/channel/*` in my Zoom Team Chat demo. Why?**

It is a route mismatch between the old and the new demo structure, according to the Team Chat troubleshooting guide in the partner-built Zoom plugin (anthropics/knowledge-work-plugins).

The fix has two parts. New pages should use these routes:

- `/team-chat/user-demo`
- `/team-chat/bot-demo`

If older UI still calls the earlier paths, the backend should keep compatibility routes for them:

- `/api/channel/list`
- `/api/channel/messages`
- `/api/channel/message`

The guide ties the compatibility routes to that condition: they stay in the backend when an older interface is still making those calls.